**One field, one value**

A field in an extraction schema for clinical-note-extract, Anthropic's skill in the anthropics/healthcare repository for structured extraction from clinical notes, holds exactly one value. Requests such as "all medications" cover many items, so the skill prescribes two runs. The list is first extracted as free text, and extraction is then re-run with a per-item schema built from that list.